A game studio's operations lead holds ether in one address across more than one network. Before checking the books, he wonders whether the outside data will hand him a single total or a line for each network.

According to the tres-asset-balance-validation skill in the TRES Finance plugin for Claude Code, he gets a line for each. The skill fetches token balances from DeBank's `all_token_list` endpoint, and it states that this endpoint returns separate per-chain entries with a `chain` field for native tokens such as ETH and BNB. It does not aggregate them across chains. Values of `chain` include `"eth"`, `"arb"` and `"bsc"`. Native tokens often appear on multiple chains in TRES Finance for a single wallet too, so the skill can use that `chain` field to pair each TRES balance with its own DeBank entry.